**The `Grade` and `Rigor` rows**

`Grade` and `Rigor` are the second and third rows of the meta block, the six-row description that accompanies a math check from the `k12-check-for-understanding` skill in Anthropic's `k12-teacher-skills` repository. `Grade` states the grade the items are written for. `Rigor` takes one of four labels: Conceptual, Procedural, Application or Mixed. The skill's math reference file, `references/math.md`, has Claude settle the label from the standard's own verbs, and a standard spanning two aspects is labeled Mixed.